A single Python setup script for a nonprofit's donor-reporting tool has to upload house style rules and then define the agent that follows them. Its author keeps mixing up which call has `beta` in its path.

In the Anthropic Python SDK, a custom skill (expertise you author and upload) is created with `client.skills.create(...)`. The Claude Managed Agents agent, a beta feature, is created with `client.beta.agents.create(...)`, which takes `name`, `model`, `system`, and a `skills` list. That list may combine `anthropic` entries for pre-built skills with `custom` entries for uploaded ones.

```python
import anthropic
from anthropic.lib import files_from_dir

client = anthropic.Anthropic()

skill = client.skills.create(
    files=files_from_dir("example_skill"),
)

agent = client.beta.agents.create(
    name="Donor Reporter",
    model="claude-opus-5-6",
    system="You write donor reports.",
    skills=[
        {"type": "anthropic", "skill_id": "docx"},
        {"type": "custom", "skill_id": skill.id, "version": "latest"},
    ],
)
```

The upload comes first because the agent definition needs the ID it returns.